A junior developer is debugging a pitch-book pipeline. He expected the component that builds the slides to pull a fresh figure straight from a data provider, and he cannot find where that connection is configured.

There is no such connection to find. In the Pitch Agent managed-agent template from Anthropic's anthropics/financial-services repository, the `deck-writer` leaf worker has no connectors at all. Its role is Write-holder, meaning that it is the single worker granted the `Write` tool. Its full tool set is `Read`, `Write` and `Edit`. The CapIQ and Daloopa connectors belong to the other two workers, `researcher` and `modeler`, which use them read-only. The template's README explains this division as being mostly about parallelism and artifact isolation.